A ❌ from the privilege-log-review skill in Anthropic's claude-for-legal litigation-legal plugin marks an entry as confidently not privileged, but it is only a recommendation. The skill records the rationale so that the attorney can spot-check the assessment. It tells Claude never to silently strip a privilege designation on the basis of its own subjective call, so the designation stays on the privilege log until the attorney removes it.